**What happens when a discovery endpoint is unreachable**

If the endpoint serving an MCP server's OAuth metadata goes down, existing Claude connections don't break immediately. Claude falls back on the old cached entry and makes another attempt on a later request, so the effect is that pending metadata changes arrive late. A change reaches users once some authorization, occurring after the default window of about five minutes, manages to re-run discovery, and from there all users get the new value. These two behaviors of Claude's discovery cache are called stale on failure and lazy refresh.